# Worked example: a 3-statement audit under the audit-xls skill

This hypothetical case follows the instructions that the audit-xls skill gives Claude. The skill is part of the earnings-reviewer agent plugin in Anthropic's anthropics/financial-services repository.

**The request.** An analyst asks for a "model review" of a 3-statement workbook and picks **model** scope, which covers the whole workbook and adds financial-model integrity checks.

**The findings.** Suppose the audit turns up three items. A cash outflow has been entered with the wrong sign, so ending cash on the cash flow statement no longer equals cash on the balance sheet. The skill warns that sign convention errors of this kind, positive versus negative for cash outflows, are extremely common. Because cash doesn't tie, the output is wrong and the finding is Critical. The second item is a formula written as `=A1*1.05`, a hardcode that counts as a Warning. The third is inconsistent color coding, which is Info.

**The summary line.** At model scope, the report opens with a line placed before the findings table. It states the model type, an overall rating chosen from Clean, Minor Issues and Major Issues, and the count at each severity. With an illustrative rating, it could read:

```
Model type: 3-stmt — Overall: Major Issues — 1 critical, 1 warnings, 1 info
```

**What happens next.** The skill bars changing anything without asking, so the wrong sign stays in the workbook for now. Claude's task at this point is to report the three findings with suggested fixes, and corrections follow only on the analyst's request.